**Q: Can my tool in the agent-sdk-workshop just return a string?**

A: Not a bare one. A Python function decorated with the Agent SDK's `@tool` in the workshop's shared library, `02-breakouts/_shared/tool_library.py`, must return a dict with a `content` list holding a text item:

```python
{"content": [{"type": "text", "text": "..."}]}
```

There is no need to type that structure out each time. Anthropic's agent-sdk-workshop provides a helper called `_text_result`, which takes your string and builds the required shape. The workshop's mocked Slack example ends this way, where `channel` and `message` are values read from the tool's inputs:

```python
return _text_result(
    f"[MOCK] Would have posted to #{channel}:\n{message}"
)
```